`docker compose up -d --force-recreate cma-server` restarts a self-hosted Claude Managed Agents server on Docker Compose. Run it from a terminal with no `ANTHROPIC_`, `CMA_`, `SSL_CERT_` or proxy variables set, and use the same `COMPOSE_FILE` value or `-f` options that started the stack. Afterward, confirm that the service shows `healthy`, and read the logs if it doesn't.

```bash
docker compose up -d --force-recreate cma-server
docker compose ps cma-server
# if the status is not healthy:
docker compose logs migrate cma-server
```